A life scientist who is tired of re-explaining their research to Claude, wants a weekly report on newly published papers in their field, and needs to judge whether a new model handles their work better can build a tool for each need. These are a workspace already familiar with the research, a paper-finding agent, and a benchmark of five tasks, all made in Claude Academy's beta course AI Fluency for Scientists.